**A results message is not a go-ahead**

Claude has asked whether to deploy and stopped, while a test job still runs in the background. When the tests finish, the application sends their output in a `user` message. No person has approved the deploy, and the message must not be treated as approval. It is simply how late results reach Claude on the Claude API once Claude has ended its turn with an async tool call running: with no wait call to answer, the application waits for a result and sends it. Claude's response may call tools or end the turn again.